After two days of chasing a bug in a museum's virtual tour page, a freelance web developer has run out of ideas and wants someone who knows Zoom's SDKs to look at it. Where should she ask, and what should she bring? The Zoom plugin in Anthropic's knowledge-work-plugins repository answers this in its "SDK Logs & Troubleshooting" reference, which names two places to get help with logs and tracking IDs. One is a support ticket at https://devsupport.zoom.us/, and the other is a post on the Developer Forum at https://devforum.zoom.us/.

In either case, the reference says to include the tracking ID and the relevant logs. The tracking ID is the Web Tracking ID, the value of the `x-zm-trackingid` response header visible in the browser DevTools Network tab, and it helps Zoom support trace her session.